A tester sends three log files from his phone to the coding session on his office computer and asks Claude to compare them. The reply discusses only two. Before sending everything again, he wants to know whether the message was lost or only partly delivered.

With Remote Control, which connects the Claude app or claude.ai/code to a Claude Code session on a local machine, attached files like these are downloaded to that machine. A failed download doesn't block the message. Claude still receives the text and every file that did download. In place of the missing files, Claude Code adds a note to the message, such as:

```text
[1 of 3 attachments did not arrive]
```

So his request got through with two of the three logs, and only the file that failed to download is missing.